A buyer may need another supplier after bad parts reached a customer. The defect was spotted on Monday afternoon, and parts were confirmed at the customer on Tuesday morning. She asks which time starts her clock.

Tuesday's time does, under the nonconformance report (NCR) contract in the claude-for-manufacturing plugin. `escape_occurred` is true when containment, the list of where suspect parts physically are, places parts at or past a customer. Two fields then become required: `affected_customers`, a list of strings, and `escape_detected_at`, a timestamp with zone.

`escape_detected_at` records when containment first placed parts at or past a customer. It is not `found_at`, which records when the defect was found. The difference matters to her because `escape_detected_at` opens the escape-to-RFQ (request for quote) window of Chain 5, the chain that runs from a supplier escape to an alternate source.